The error log of a car-rental chat service shows a 400 response reading `role 'system' is not supported on this model`. It appears only when the service tells Claude, partway through a booking, that the customer has moved to the returns desk.

The service sends that notice as a mid-conversation system message, a `{"role": "system", ...}` entry appended to `messages` in a Claude API request. This feature is model-gated: some models accept it, and a model that does not answers with exactly that 400 error. The message points at the chosen model, so the value of `model` is what needs checking.

```python
response = client.messages.create(
    model=MODEL_ID,  # must support mid-conversation system messages
    max_tokens=16000,
    messages=history + [
        {"role": "user", "content": user_message},
        {"role": "system", "content": "Customer is now at the returns desk."},
    ],
)
```

With the Anthropic Python SDK, no beta header is involved; `MODEL_ID` has to name a supporting model.